**Out of curiosity, why does the Zoom Video SDK for Windows make me go through a separate object for screen shares when camera video hangs right off the user?**

The difference is how many streams a user can have. According to the Zoom plugin's `video-sdk/windows` skill, each user has one video stream, so `user->GetVideoCanvas()` is enough to reach it. Sharing supports multi-share, meaning a single user can have multiple share actions, so your code uses the `IZoomVideoSDKShareAction*` delivered to the `onUserShareStatusChanged` callback. Each `IZoomVideoSDKShareAction` object represents one specific share stream and contains that stream's share status, its type and its rendering interfaces.